The developer of a language-tutoring app keeps sending learners back through a login screen whenever the app needs fresh proof of who they are. She wants the relationship with each learner's Claude account to last. In Sign in with Claude, a beta feature of Claude Platform, the thing that provides this is a sign-in connection: the record of a lasting link between an app and a user's Claude account. After the learner signs in with Claude, the connection lets the tutoring app get new ID tokens without another sign-in. Anthropic makes the connection when the learner approves offline access, the permission that lets the app keep its access. Neither side is locked in, because the developer or the learner can end the connection by unlinking the app.